**What paper trail does an automated Claude migration leave?**

*I dislike tools that rewrite code silently. What will `/claude-api migrate` tell me?*

Quite a lot. While it edits, the `claude-api` skill's `migrate` subcommand explains each change and the reason for it. It also flags prompts that might behave differently on the target Claude model, in four categories: length control, tool triggering, subagents and instruction following. At the end you receive a checklist of items to verify yourself. That list typically holds integration tests, prompts that control length, and new cost and rate limit baselines. The checklist is work assigned to you, so set aside time for it after the edits land.